# Review comments on a draft MCP governance cheat sheet

A contributor drafted a short summary of roles in the Model Context Protocol (MCP) project. Each draft line appears below with the reviewer's correction.

> Community Moderators can ban users permanently.

Change this. Moderators may warn, mute or temporarily ban users for Code of Conduct violations, using their tools on Discord and GitHub Discussions. They also have access to private moderator channels.

> A moderator named in a report asks another moderator to handle it.

The moderator does recuse, but incidents a moderator is party to go directly to the Core Maintainers, who also receive serious or complex incidents on escalation. Add that moderators log their actions, keep incident details confidential and coordinate for consistent enforcement.

> Moderators serve until they resign.

Incomplete. Stepping down is allowed at any time, and Core Maintainers can also remove a moderator for falling short of moderation standards or breaching the Code of Conduct.

> Core Maintainers pick every new Lead Maintainer by two-thirds vote.

Incorrect. Remaining Lead Maintainers appoint the successor, by majority if more than one remains. Only when none remain do Core Maintainers appoint, by majority vote within 30 days; the two-thirds vote governs the project meanwhile. Succession starts with the departing Lead's written notice or, when notice cannot be given, a determination by the remaining Leads or the Core Maintainers that the person cannot continue.

> The release retrospective lists critical fixes.

Expand it. After each release, the release managers cover critical fixes after hard freeze, wait times in the Specification Enhancement Proposal (SEP) review queue, soft freeze readiness, SDK beta availability, and their own workload while cycles overlap.